**Walkthrough: a nightly sync that writes the same settings back**

Suppose a job keeps each Slack channel's intended Claude Tag settings in a file and sends them every night through the Claude Tag API (beta header `experimental-claude-tag-2026-10-21`, Claude Enterprise organizations only). One channel's update body is:

```json
{
  "settings": {
    "environment_id": "ccpool_<pool ID>",
    "reply_mode": {"type": "always_awake"}
  }
}
```

`environment_id` says where sessions run. `always_awake` makes Claude reply when it can help, without ceasing to read the channel on its own.

**Night one: nothing has drifted.** The pool is restricted, which means that only some members may use it. The job got its ID from an ordinary read, which returns the `ccpool_` ID like any other pool's. Sending that ID back to the channel that stores it makes no change to the environment. The reply mode passes too. Even if `always_awake` isn't available in this channel, the `400` for an unavailable mode is skipped when the channel already stores that mode. The same exception covers `thread`, which might be unavailable to a channel or to the whole organization.

**Night two: a person intervened.** A teammate switched the channel to `mention_only` in Slack, and that choice replaced the stored mode. Claude Tag read-only mode wouldn't have prevented it, because a mode chosen in Slack or claude.ai still replaces the stored one there. The channel no longer stores `always_awake`, so the exception is gone: if the mode isn't available in the channel, tonight's request returns `400`.

**What the file must allow for.** Among the six settings, `reply_mode` is the one that people also change in this way, that only a channel can store and that can't be cleared. Keep it per channel, and read it again before overwriting it.